Kofi keeps a spreadsheet of Model Context Protocol (MCP) servers for his engineering team. He copied each entry once and now wonders which columns can go stale.

In the MCP Registry, currently in preview, server metadata is generally immutable. The exception is the `status` field, which may later be updated to values such as `"deprecated"` or `"deleted"`. An entry that looked fine on the day he copied it can carry a different status today.

For aggregators, the downstream consumers that store registry data, the recommendation is to keep their copy of each server's `status` current. Kofi can do so by periodically calling `GET /v0.1/servers` on `https://registry.modelcontextprotocol.io` with the `updated_since` query parameter and writing the returned `status` values into his sheet. As a preview service, the registry may also undergo data resets before general availability.